**Q: Redacting a memory version on Bedrock is a DELETE on the version's URL, isn't it?**

No. In the beta Claude API reference for Amazon Bedrock, Redact a Memory Version is a POST request, and it goes to a `/redact` segment added after the version ID:

```
POST /anthropic/v1/memory_stores/{memory_store_id}/memory_versions/{memory_version_id}/redact
```

Two IDs are filled in: `{memory_store_id}` for the memory store and `{memory_version_id}` for the version to redact. Without the trailing `/redact`, the path is the one that Retrieve a Memory Version reads with a GET. Of the three Memory Versions endpoints on Amazon Bedrock (list, retrieve and redact), redact is the only one that uses POST.